In a mock-up for a debate-practice app's admin panel, flagged cases have three buttons: "open", "save draft reply" and "send reply". The developer wants to know which have a matching call on Claude Models on Google Cloud (Anthropic managed).

The Safety Cases API supplies these routes, all limited to `roles/claude.admin` among the predefined Google Cloud IAM roles:

| Action | Route | Permission |
| --- | --- | --- |
| List cases | `GET /v1/compliance/review/cases` | `complianceReviewCases.list` |
| Read a case | `GET /v1/compliance/review/cases/{id}` | `complianceReviewCases.get` |
| List notices | `GET /v1/compliance/review/notices` | `complianceReviewNotices.list` |
| Respond | `POST /v1/compliance/review/cases/{id}/respond` | `complianceReviewCases.update` |

"Open" maps to reading a case. The `respond` route is the single write among the compliance routes, and responding closes the Safety Case. The developer therefore keeps drafts inside the app and relabels the last button "send reply and close case".